**Q: Does the Zoom bot's AssemblyAI client ignore everything except finished transcript messages? That's how I remember it.**

That's right. The example `AssemblyAIClient` in the Zoom plugin's Linux transcription bot guide (anthropics/knowledge-work-plugins) parses every incoming WebSocket message as JSON, but it acts only when `message_type` equals `"FinalTranscript"`. For those messages it reads `text` and `confidence`, prints both, and saves the text with a timestamp to a database.

```cpp
json result = json::parse(message);
if (result["message_type"] == "FinalTranscript") {
    std::string text = result["text"];
    float confidence = result["confidence"];
    std::cout << "[TRANSCRIPT] " << text << " (confidence: " << confidence << ")" << std::endl;
    save_to_database(text, timestamp);
}
```

The confidence value is printed but is not passed to `save_to_database`.